**Q: I'm building an MCP server with OAuth. Can I just write the auth server's URL in my README and let client developers configure it?**

A README alone doesn't meet the Model Context Protocol (MCP) specification, version 2026-07-28. MCP servers MUST implement OAuth 2.0 Protected Resource Metadata, defined in RFC 9728, to tell clients where their authorization servers are located. Protected Resource Metadata is a document that your server returns about itself, and MCP requires it to contain the `authorization_servers` field with at least one authorization server in it. Omitting the field or leaving it empty breaks the requirement. MCP doesn't spell out the specific use of `authorization_servers` beyond that, so consult RFC 9728 for implementation details.